The finance department of a health insurer spends its day in Microsoft's productivity apps and asks to use Claude alongside them. The request lands with the administrator of the insurer's HIPAA-ready Claude Enterprise organization, who wants to know how the HIPAA agreement treats it.

The product is Claude for Microsoft 365, and it is available to use in Claude Enterprise. However, some of its features are in beta and are not covered under Anthropic's Business Associate Agreement (BAA), the agreement Anthropic provides for its HIPAA-ready services. The administrator therefore cannot treat the whole product as covered simply because the organization accepted the BAA.

Enabling it carries a duty: administrators who turn on Claude for Microsoft 365 are responsible for ensuring that their workforce uses it in compliance with applicable legal obligations. The finance team should hear about the uncovered beta features before rollout.